**Compliance API file 404: is there one standard fix?**

There are three, chosen by the ID. Work down this list and stop at the first match:

1. **The ID came from a message's `generated_files` array.** Look up the chat it came from with Get chat messages.
2. **It starts with `claude_proj_file_`.** Call `GET /v1/compliance/apps/projects/{project_id}/attachments` to get the current ID.
3. **It starts with `claude_file_`.** Reconcile it against recent `claude_file_uploaded` or `claude_file_deleted` activities in the Activity Feed. Look for the chat's `claude_chat_deleted` activity too, since a file removed with its chat has no `claude_file_deleted` activity.

Order matters: where the ID came from is checked before its prefix.